The top-level `input_tokens` value in a Claude API token counting response is the post-edit count when the request includes context management. It reflects the prompt after context editing (beta header `context-management-2025-06-27`) has cleared content, not the prompt as originally supplied. The count from before any clearing is one level down, at `context_management.original_input_tokens`. In this output, the edited prompt is 25,000 tokens and the unedited one was 70,000:

```json
{
  "input_tokens": 25000,
  "context_management": {
    "original_input_tokens": 70000
  }
}
```